**A mistyped `grant_type` may not produce a JSON error**

Sending an unknown `grant_type` or a parameter that's too long can bring back a body that isn't JSON in Claude Platform OAuth (beta), as can a rate limit or an outage at `auth.claude.com`. Code calling the token or pushed authorization request (PAR) endpoint should check for a string `error` and, without one, decide by status. Refreshes go to refresh-failure handling whatever the status. Otherwise, `501` (endpoint turned off by Anthropic) is never retried, `429` and the remaining `5xx` statuses are retried with backoff, and anything else indicates a faulty request.